# The web search tool in the Claude API beta Messages endpoint

A tool definition for web search in the beta Messages endpoint (`POST /v1/messages`) starts from two fields. The `type` names a dated version of the tool, such as `"web_search_20250305"` or `"web_search_20260209"`. The `name` is `"web_search"` in both of those versions, and it is the label by which the model calls the tool and by which the tool shows up in `tool_use` blocks. The smallest definition is therefore:

```json
{"type": "web_search_20250305", "name": "web_search"}
```

Several optional fields on `web_search_20250305` shape what the tool does.

**Which sites can appear.** Supplying `allowed_domains`, an array of strings, means that results come from those domains and no others. Supplying `blocked_domains` works from the opposite side: the listed domains never appear in results. A definition may carry one of these arrays or the other, because the two cannot be used alongside each other.

**How often the tool runs.** The number in `max_uses` is the most times the tool can be used in the API request. Its lowest permitted value is 1.

**Where the user is.** The `user_location` object holds parameters for the user's location, and its purpose is to make search results more relevant.

The following definition confines results to one domain and permits at most three uses in the request:

```json
{
  "type": "web_search_20250305",
  "name": "web_search",
  "allowed_domains": ["example.com"],
  "max_uses": 3
}
```

Because `allowed_domains` is present here, `blocked_domains` has to stay out of this definition.